Whenever Kwame needs to edit his team's testing rules for Claude Code, he scrolls through one wall of text in which style, testing and workflow notes run together. He would like a separate file for each topic.

CLAUDE.md, the guidance file Claude loads at launch, supports this through the path-to-file import syntax: an `@` followed by the path of the file. Kwame moves each topic into its own file and points to them from the project CLAUDE.md:

```
@.claude/conventions/code-style.md
@.claude/conventions/testing.md
@.claude/conventions/workflow.md
```

The testing rules now have a file of their own that is easy to find. The benefit is organization only. At launch, Claude expands each imported file inline where it was referenced, so the amount of context Claude has to read stays the same.